Before a new manual test case is created in TestDino, Claude is told to settle where it goes by confirming or resolving the target suite. As for what the case contains, steps, preconditions, and postconditions belong in it on one condition: that the user has supplied them. Both rules sit under "When creating a case" in testdino-manual-tests, a skill from the TestDino plugin.